# Walkthrough: a `best_effort` retry in Python, followed by a credit check

With the `best_effort` mode of the fallback credit beta, a retry succeeds whether or not its token works, so a successful response alone doesn't show which price was charged. This walkthrough sends such a retry with the Anthropic Python SDK and then reads the outcome. The token comes from a refusal on the Messages API and lets the fallback model bill cached content at its read price.

```python
client = anthropic.Anthropic()
messages = [{"role": "user", "content": "How do I prevent buffer overflows in C?"}]


def send(model, token=None):
    return client.beta.messages.create(
        model=model,
        max_tokens=1024,
        cache_control={"type": "ephemeral"},
        messages=messages,
        fallback_credit_token=(
            {"token": token, "mode": "best_effort"} if token else anthropic.omit
        ),
        betas=["fallback-credit-2026-07-01"],
    )


response = send("claude-opus-5-5")
details = response.stop_details
if details and details.type == "refusal":
    response = send("claude-opus-4-8", details.fallback_credit_token)
print(response.usage)
```

The object takes the place of the token string. Should the token fail, the retry is answered at the normal price instead of returning an error. The example uses no server tools, and it omits the field when a refusal has no token.

To learn whether the discount applied, look at `usage.fallback_credit.status.type` on the retry. The value `redeemed` confirms it. For a long conversation with 100,000 cached tokens, a credited retry reports:

```json
{
  "usage": {
    "input_tokens": 32,
    "cache_creation_input_tokens": 0,
    "cache_read_input_tokens": 100000,
    "output_tokens": 264,
    "fallback_credit": { "status": { "type": "redeemed" } }
  }
}
```

All 100,000 credited tokens are counted as cache reads, and the cache-write count is 0.